Prompting covers every kind of tool call in the TypeScript reference custom tool loop for Claude Managed Agents (beta), while execution covers only one. A state of `"ask"` leads to the `confirm` step regardless of type. `"allow"` leads to the `run` step solely for `agent.custom_tool_use`. Other non-custom calls, and calls marked `"deny"` or `"closed"`, get no step. An unrecognized value on a custom call produces a rejection and no execution:

```typescript
new Error(`Not running ${call.id}: its permission is ${state}`)
```

The function making these choices is `nextStep(call)`, which prefers the tracked state and falls back to `call.evaluated_permission`.